**I assumed the subpoena-triage memo just lists facts and dates and never says what to do. Am I wrong?**

You are. The memo template of the subpoena-triage skill, in the litigation-legal plugin of Anthropic's claude-for-legal repository, has a Recommendation section of two paragraphs. Those paragraphs cover what to do, the objection posture, the production posture, whether outside counsel or the in-house team handles the objections, and whether to move to quash the subpoena. The skill stops at recommending: it surfaces the option of a motion to quash but does not prepare the motion, and it produces an objections framework but not the final objections letter.